**Glossary: addresses and secrets of an MCP tunnel**

These terms appear in the Claude Console for MCP tunnels on Claude Platform, which are in research preview.

**Domain.** The value assigned to a tunnel, shaped like `abcd1234.tunnel.anthropic.com` and shown under **Connection** on the tunnel's detail page. The routes of your proxy are its subdomains.

**Token.** The other **Connection** field. Clicking the eye icon (**Show token**) fetches it, and the copy icon copies it so that you can place it in the tunnel stack's secret store.

**Subdomain.** A field on the MCP server card in the **Create session** dialog box for Claude Managed Agents. It takes the subdomain that the proxy's `routes` map sends to the MCP server, such as `wiki`.

**Path.** The field on the same card for the path that the MCP server expects, such as `mcp`.

**Resolves to.** The line that joins subdomain, tunnel domain and path, giving `https://wiki.abcd1234.tunnel.anthropic.com/mcp` for the values above.

**Connect.** The control on the card for saving a credential in a vault. It matters when the server requires OAuth or a bearer token, because the tunnel carries traffic to the server without authenticating to it.

**Needs vault.** A label the card may show in place of **Connect**. Add a vault under **Credential vaults** that holds a credential for the **Resolves to** URL. Both **Connect** and **Needs vault** can be ignored for a server that requires no authentication.

**Tunneled MCP server.** A server in your private network that is reached through the tunnel. It can be added to a Managed Agents session, and the same server can be called from the Messages API instead.